**My draft pull request has no approval check**

Suppose you opened a GitHub pull request as a draft and see nothing that reports who still needs to approve it. The draft state explains the absence, since drafts don't receive the **Claude Approvals** check. Mark the pull request ready for review to get it. If the check stays missing after that, move on to other causes, such as a policy file that isn't at `.claude/approvals.yml` on the default branch.